Priya, a lab data engineer, wrote a small tool server that looks up sample records. It runs on her laptop over stdio, and she has packaged it as a desktop extension. Her team now wants Claude to use the same tools when they mention it in their channel.

Claude Tag can connect a custom MCP server, but not in that form. The server must be a remote endpoint that Claude can reach at a URL over the internet. Claude Tag sessions run in a cloud sandbox that Anthropic hosts, not on anyone's machine, so a process on Priya's laptop is out of reach. Packaging it as a desktop extension doesn't change that.

Priya's first step is to host the server as a remote endpoint. Once it has a URL, an admin can connect it under **Organization settings > Claude Tag**.